**`file_id` in Messages API content blocks**

`file_id` is the unique identifier that the Files API returns for an uploaded file. In the Messages API, a request refers to the file by that ID in one of three block types: `document`, `image` or `container_upload`. The Files API itself is available on every model, and a `file_id` reference works on all models that support the given file type.